`write_credentials_file` is a Python function that stores a Linked billing customer's OAuth access token in an agent's sandbox (Claude Platform OAuth, beta). It runs as the agent's user, creates a temporary file with mode `0600`, and renames it over the old file, so the agent never reads half a file.

```python
import json
import os
import tempfile
from pathlib import Path


def write_credentials_file(
    config_dir: Path, profile: str, token: str, expires_at: int
) -> None:
    """Run this in the sandbox, as the agent's user."""
    credentials_dir = config_dir / "credentials"
    credentials_dir.mkdir(mode=0o700, parents=True, exist_ok=True)
    body = {"type": "oauth_token", "access_token": token, "expires_at": expires_at}
    handle, temporary_path = tempfile.mkstemp(dir=credentials_dir)  # mode 0600
    with os.fdopen(handle, "w") as temporary_file:
        json.dump(body, temporary_file)
    os.replace(temporary_path, credentials_dir / f"{profile}.json")
```